# Worked example: delivering a label list through a Claude apps gateway

An organization serves its Claude Desktop settings from a Claude apps gateway with three replicas and two policies. Both policies contain a local Microsoft 365 connector entry. The administrator wants the connector to block two Microsoft Purview sensitivity labels.

**Gateway first.** All three replicas are upgraded to Claude Code v2.1.321 or later before anything else changes. An earlier gateway won't start if the `sensitivityLabels` field is present.

**The entry.** The field belongs inside the Microsoft 365 entry in `managedMcpServers`. In JSON, the entry looks like this:

```json
{
  "name": "Microsoft 365",
  "server": "microsoft365",
  "tenantId": "DIRECTORY_TENANT_ID",
  "clientId": "APPLICATION_CLIENT_ID",
  "sensitivityLabels": [
    { "labelId": "LABEL_GUID_1", "effect": "block" },
    { "labelId": "LABEL_GUID_2", "effect": "block" }
  ]
}
```

In the gateway's policy, the administrator writes `managedMcpServers` as a YAML list and avoids a single quoted string. Where the in-app configuration window or the Enterprise Admin Console is used, the equivalent is **Connectors**, the Microsoft 365 server, then **Add** under **Sensitivity labels**, with **Label GUID** filled in and **Effect** set to `block`.

**Limits.** Two labels are well under the maximum of 48. One entry had `organizations` as its `tenantId`, so the administrator replaces it with the tenant's GUID; a label list rules out `common`, `organizations`, and `consumers`. The labels go into both policies, and they would go into any additional local Microsoft 365 entry, because a list covers only the entry that holds it.

**A typo.** In one policy the field name is misspelled. Managed devices show no error and nothing is blocked. The administrator finds the cause in `main.log` in Claude Desktop's logs directory. A list that wasn't valid would have behaved differently: the connector stays off until it's fixed, and `main.log` explains that case too.